**Updating RTMS app status for a Zoom Video SDK session**

When a Zoom Video SDK session's Realtime Media Streams app status needs to change, the request is a PATCH to `/videosdk/sessions/{sessionId}/rtms_app/status`. The path segment `rtms_app` carries the abbreviation RTMS, which stands for Realtime Media Streams. In `video-sdk-api.md`, the endpoint reference of the partner-built Zoom plugin for Claude, this call appears under the operation ID `updateSessionRtmsAppStatus`.